When a workspace's storage is not yet ready, Claude Messages API calls fail with a 503, and the suggested wait before another attempt is one minute. Ten minutes without change is the point to escalate: look at the status shown under Storage destinations in the Claude Console first, and reach the Anthropic account team after that. The error code attached to this condition is `storage_not_ready`.